# On-Call Runbook: Research Agent Alerts Involving Server-Side Fallback

The agent streams from a Claude 5.5 model on the Claude API, uses strict tool use and server tools, and enables server-side fallback, the beta (`server-side-fallback-2026-07-01`) that moves refused requests to another model.

**Alert: refusal with incomplete tool input.**
Fallback models can call tools like the requested model, but a stream isn't retried while a tool-use block is open, whether for a client tool, server tool or MCP tool. Expect the refusal and possibly cut-off input. Check whether it carries a fallback credit token, which is meant for a retry of your own. Switching off streaming is documented to get a retry here only for requests without a schema.

**Alert: refusals persist under `fallbacks: "default"`.**
With a schema and a requested model of Claude 5.5 or earlier, default routing passes over models later than Claude 5.5. Reaching one requires naming it in `fallbacks`.

**Alert: 400 after a later model was listed.**
Look for a strict server tool other than code execution. That tool combined with a listed model later than Claude 5.5 produces the error.

**Alert: `schema_enforcement_failed`.**
This is a rare outcome of an attempt on a listed later model, which follows that model's rules.

**Alert: missing token, or 400 when redeeming it.**
This applies once a fallback model (or the requested one) is later than Claude 5.5 and the refusal followed output that broke the schema. A mismatched tool call leaves no token. Mismatched JSON output can make redemption fail with a 400. In that event:

1. Determine whether a server tool ran.
2. If not, resend without the token.
3. If so, surface the error and do not retry, since the tool would run and be charged a second time.